**`agents/setup.sh` in the Daily brief quickstart**

`agents/setup.sh` is the setup script of Anthropic's Daily brief quickstart, run after the Slack and GitHub tokens are placed in `.env`.

```bash
cp .env.example .env        # put the two tokens in it
agents/setup.sh
```

A single `ant apply` creates the agent, environment, memory stores, vault and deployment in the user's workspace. The script next adds the two credentials to the vault, so no secret ever passes through `ant apply`. It finishes by attaching the vault to the deployment and pausing the schedule.